An organization on Claude Platform on AWS that has a Legacy Zero Data Retention (ZDR) arrangement can't switch its **Legacy ZDR** workspaces to Enterprise Frontier Safeguards (beta) in the Claude Console. The route is a new workspace, with the **Enterprise Frontier Safeguards** card chosen while that workspace is being created. Finish checking the new setup before moving any traffic off the old workspaces. On those older **Legacy ZDR** workspaces, the card shows as **Ineligible**.